The `cwd` option of `ClaudeAgentOptions` in the Python Claude Agent SDK names the project directory that a conversation belongs to. The SDK files the transcript under `~/.claude/projects/<encoded-cwd>/<session-id>.jsonl`, so all calls sharing a `cwd` end up in one bucket. `list_sessions(directory=...)`, available from v0.1.51, reads that bucket later.

```python
from claude_agent_sdk import ClaudeAgentOptions, list_sessions

opts = ClaudeAgentOptions(cwd=DEMO_DIR)  # pass to query(options=opts)
sessions = list_sessions(directory=DEMO_DIR)
```

Here `DEMO_DIR` is the project directory path as a string.